**Our organization's transparency log has older entries starting with `0x01` and newer ones starting with `0x02`. Did a migration stop halfway?**

Nothing is half-finished, because old leaves are never migrated. In the Access Transparency transparency log (beta), the first byte of an entry is its leaf version. A leaf does not change after it is written, so it keeps its version permanently, and a single log can hold several versions side by side.

The changeover is one-directional. After your log begins writing a version, every new leaf uses that version until the log begins writing the next one. That holds even for events that have none of the version's optional fields. An event without `user_profile_id` still gets a `0x02` leaf once the log is writing `0x02`.